Validate Plugin Marketplace Archive can be called from curl with a single command. It uploads a `.zip` of the marketplace directory and returns a report on whether that marketplace would synchronize into claude.ai:

```bash
curl https://api.anthropic.com/v1/organizations/plugin_marketplaces/validate_archive \
    -H 'Content-Type: multipart/form-data' \
    -H 'anthropic-version: 2026-10-21' \
    -H "Authorization: Bearer $ANTHROPIC_API_KEY" \
    -F 'archive=@/path/to/archive'
```

`$ANTHROPIC_API_KEY` must hold an Admin API key with the `read:plugins` or `write:plugins` scope; `read:org_audit` and `read:compliance_org_data` do not grant access. The Plugins API is open to Claude Enterprise organizations only, excluding Claude Platform (Claude Console) organizations and organizations with HIPAA readiness enabled.